**Agent, system, Anthropic and SCIM actors**

Not every record in the Claude Compliance API activity feed points to one of your users. An agent working under its own identity, with an `agent_id` like "cagt_01HX...", is an `agent_actor`. Background automation run by Anthropic systems without any user or customer credential is a `system_actor`, and its optional `service` field gives the process name when known. An actor holding `directory_id`, `workos_event_id` and possibly `idp_connection_type` is a `scim_directory_sync_actor`. The remaining type, `anthropic_actor`, may include an `email_address`.

```json
{ "type": "scim_directory_sync_actor", "directory_id": "...", "workos_event_id": "..." }
```